An engineering lead, Marcus, was pleased when his team's AI agent helped close tickets faster than ever. Then he found that a week of finished work rested on a misunderstanding of what the release was for, and there was far more to redo than usual.

Claude Academy's course "Building Effective Human-Agent Teams" explains the pattern. Teams that combine people and AI agents tend to complete tasks at a higher rate. For that reason, misalignment and error cost them more too. The course calls setting the stage for success critical.

For Marcus, setting the stage means putting four things in place: clear roles, a written north star that states the team's goal, the right information access, and trust. A written goal that the agent could read addresses the kind of misunderstanding his team paid for.